A working folder in Claude Cowork is a single folder on the user's machine that Claude reads from and writes to. For repurposing a webinar, the user drags in the transcript and slides, plus attendee questions and a brand-voice guide if wanted (those two are optional), then gives Claude access to the folder in the Claude desktop app. Claude reads the files where they sit and saves every draft back as its own file alongside them. The user reviews locally and publishes from wherever they normally do.